**Leaving room for 10000 thinking tokens on Opus 4.6**

To give Opus 4.6, or an earlier Claude model with extended thinking, a budget of 10000 tokens, the request's `max_tokens` must be larger than 10000. A value of 16000 is accepted, while 1000 makes the Claude API return an error:

```
thinking: budget_tokens=10000, max_tokens=16000   # correct
thinking: budget_tokens=10000, max_tokens=1000    # error
```

The constraint is a strict inequality: the thinking budget parameter, `budget_tokens`, must be less than `max_tokens`.